**Removing Claude and its data from a whole Slack workspace**

An organization that wants Claude gone from a Slack workspace, along with that workspace's Claude data, has a step that does both. The data erased matches what disconnecting the workspace erases, but disconnecting leaves the app installed. On Enterprise Grid the result can differ: when the Grid is connected to Claude and an org-wide installation covers the workspace too, Claude continues to operate and deletion may not occur. The step is uninstalling the Claude Tag app, last and most complete of the six ways to stop it responding.